**Archiving versus deleting a session from Go**

A Managed Agents session can be archived or deleted, and these are different Claude API requests. Archiving posts to /v1/sessions/{session_id}/archive, and the result keeps the regular session type, `*anthropic.BetaManagedAgentsSession`. Deleting uses the DELETE verb on /v1/sessions/{session_id}, and the result is an `*anthropic.BetaManagedAgentsDeletedSession`. In the Anthropic Go SDK, the beta methods for these are `client.Beta.Sessions.Archive` and `client.Beta.Sessions.Delete`.

```go
// archiveBody is an anthropic.BetaSessionArchiveParams
session, err := client.Beta.Sessions.Archive(ctx, sessionID, archiveBody)

// deleteBody is an anthropic.BetaSessionDeleteParams
deleted, err := client.Beta.Sessions.Delete(ctx, sessionID, deleteBody)
```